**Briefing: the hybrid-work problem behind Zoom AI Companion's meeting recaps**

*Background.* Anthropic's case study on Zoom frames Zoom AI Companion, Zoom's AI assistant, as a response to the time and productivity problems that came with the surge in remote work. To size those problems, it cites a survey conducted by Morning Consult and commissioned by Zoom.

*Survey findings.*
- Among leaders, 82% reported insufficient time between meetings or chats to complete tasks. Among employees, 72% reported the same.
- Over one-third of leaders (35%) spent three or more hours daily on in-person meetings or email.
- Of leaders whose teams use AI, 84% reported faster task completion and increased productivity.

*Zoom's conclusion.* Zoom identified a need to streamline workflows so that users could concentrate on tasks requiring human creativity and strategic thinking. It saw generative AI as a potential solution.

*Product response.* Two AI Companion features, Meeting Summaries and meeting next steps, target time lost to meetings. In both, Anthropic's Claude helps generate automated recaps and next steps. The stated aim is that participants stay engaged in the discussion without worrying about taking notes, so that employees can give their attention to strategic conversation rather than documentation.